A developer moving a research assistant to Amazon Bedrock swapped the model for one session by writing `claude-sonnet-5-5`, and the create call came back with a 400 error.

When creating a Claude Managed Agents session on Amazon Bedrock (beta), the `model` field inside an `agent_with_overrides` object must be an inference profile ID, such as `us.anthropic.claude-sonnet-5-5`. It goes in as a string, or as `id` in an object. The prefix, for example `us.`, `eu.` or `global.`, decides where the model runs. Three forms are refused with a 400 error: a Claude model name (`claude-sonnet-5-5`), an ID lacking the geography prefix (`anthropic.claude-sonnet-5-5`) and an inference profile ARN. Omitting `model` uses the agent's own model.

```json
{
  "agent": {
    "type": "agent_with_overrides",
    "id": "<agent ID>",
    "model": "us.anthropic.claude-sonnet-5-5"
  },
  "environment_id": "<sandbox ARN>"
}
```